**TROUBLESHOOTING and CHANGELOG in a command's documentation comment**

TROUBLESHOOTING and CHANGELOG are the last two headings of the HTML documentation comment that the plugin-dev command-development skill's documentation-patterns reference recommends for a Claude Code slash command. TROUBLESHOOTING covers common issues: known problems, solutions and workarounds. CHANGELOG records version history, meaning what changed when, with breaking changes highlighted and migration guidance.

```markdown
TROUBLESHOOTING:
  - If branch not found: Check branch name spelling
  - If permission denied: Check repository access

CHANGELOG:
  v1.0.0 (2025-01-15): Initial release
  v0.9.0 (2025-01-10): Beta version
```